**A request for the mail administrator from a self-hosted Managed Agents operator**

Some mail errors on a self-hosted Claude Managed Agents server have to be handed to whoever runs the mail server. One such case arises when the mail server presents no sign-in form that the sender is able to use. Ask the mail administrator to turn on either `PLAIN` or `LOGIN` sign-in, and restart your server when that is done. The text to quote in the request is `the server offers no sign-in form this sender can use`, copied from the server log or from `check-mail` output.